What should a chat interface display in the stretch when Claude is still reasoning and no answer has begun? The thinking summary can be delivered in a stream through the Claude API, but it doesn't fill that gap on Claude Opus 5.6 or Claude Sonnet 5.6, where it shows up after the reasoning is finished. The feature meant for a brief status line during thinking is called thinking titles.